**Claude Marketplace**

Claude Marketplace, at claude.com/marketplace, is the website for browsing plugins, connectors, partner products, and service partners. It has no submission process of its own. A developer who arrives from Claude Marketplace with a plugin or MCP connector to publish submits it to Anthropic's directory instead, which is the catalog of plugins and connectors that people browse inside Claude at claude.ai/directory.